Marcus, a landscape architect, has put off making a website for his work for years. He assumes it would mean learning to program or spending a weekend with tutorials, and he has never published anything on the internet.

He can do both parts with Claude: build a portfolio webpage and learn how to deploy it live, meaning publish it on the internet, without writing a line of code. Claude Academy lists creating a custom webpage as a personal use case of about 15 minutes. Marcus describes the site he wants, uploads his resume, project descriptions and design inspiration, and receives a portfolio page from Claude. He then asks Claude to walk him through publishing it, stating that he has never deployed a website and needs steps that require no coding knowledge.